**"Get access": which Safety Cases API errors it resolves**

"Get access" is the Safety Cases API setup procedure, and comparing your setup with each of its steps is the remedy in two situations. The first is a 401, 403, or 404 when you list Safety Cases. The second is a 403 on a message read (a request to read a flagged message) on Claude Platform on AWS or Claude Models on Google Cloud (Anthropic managed).